When an exact ask rule and a broader deny rule both match the same shell command, the deny wins: the user sees no prompt and the command is refused. This applies to a session's exact ask rules for Bash and PowerShell. Separately, running `which` with any flag outside a lookup/display set now makes the Bash tool request permission first. Both behaviors were introduced in Claude Code version 2.1.319.